Before version 0.1.0, the Python SDK then called the Claude Code SDK split its prompt configuration across two fields named `custom_system_prompt` and `append_system_prompt`. When the library became the Claude Agent SDK in 0.1.0, it simplified this by combining both into one field. The change was breaking for code that used the separate fields, and the name of the combined field is `system_prompt`.